The `zoom-meeting-sdk-web-client-view` skill belongs to the partner-built Zoom plugin for Claude, kept in the GitHub repository anthropics/knowledge-work-plugins. It covers Client View, the full-page meeting experience of the Zoom Meeting SDK for Web. Its front matter marks it as not user-invocable and lists five trigger phrases:

```yaml
name: zoom-meeting-sdk-web-client-view
user-invocable: false
triggers:
  - "meeting sdk client view"
  - "zoommtg"
  - "full page zoom ui"
  - "password"
  - "preparewebsdk"
```